The compatibility strategy in the Zoom Phone migration notes of the Zoom plugin, a partner-built Claude plugin in anthropics/knowledge-work-plugins, makes two recommendations about naming. During transition windows, developers should add adapters for old and new field names. For all new features and schemas, they should prefer v3 naming. These two points follow the strategy's advice to standardize storage fields.